A security lead at a state agency does her team's work in Amazon's government cloud. In December 2026 she wants to know which of Anthropic's models her analysts could use to hunt for weaknesses in the agency's systems, and where they would reach them.

Anthropic answered this on November 30, 2026. It announced that verified U.S. public sector security teams can use three models for cyber defense: Claude Mythos 5.2, Claude Opus 5.5 and Claude Sonnet 5.5. The models are reached through Amazon Bedrock in AWS GovCloud (US).

The word "verified" matters for her plan. Verification comes through Anthropic's Cyber Verification Program, to which account owners and admins apply on behalf of their security teams. For Claude Mythos 5.2 there are additional eligibility requirements, and not every applicant will qualify.